# What a Claude Code Mod Is

In the anthropics/claude-code repository, a mod is a Claude Code plugin whose behaviour lives in a hooks module. That module has a single entry, `register(on, options)`, which hooks the engine's events as functions of the form `($, e, next)`. Seven mods ship inside Claude Code: `sec-default`, `diff`, `telemetry`, `agents-md`, `privacy`, `hipaa-default` and `easel`. The repository's `mods/` folder holds their source, published as it is built into the binary.

Every mod folder is a complete plugin. It contains `.claude-plugin/plugin.json`, a `hooks/hooks.json` that names the module, and TypeScript under `hooks/`. That TypeScript is typed against the plugin API's declarations through `import type … from 'claude-code'`, and the declarations are kept in the `types/` directory of the mods folder. The file `types/claude-code.d.ts` is generated, and its text matches the declarations embedded in the engine byte for byte. It carries no tool table, which leaves a tool's input untyped there, so a hook that reads something like a Read's `file_path` narrows it.

Two built-in mods add things to look at during a session. The `diff` mod provides `/diff`, which opens a pane beside the transcript showing the session's uncommitted changes, file by file with their hunks, and refreshes it as Claude edits files and runs commands. The `easel` mod draws charts in the transcript itself: Claude gets a chart tool, and charts appear automatically under MCP results that are metrics over time.

To read a mod while it runs from source, point Claude Code at its folder:

```
claude --plugin-dir mods/diff
```